**Audience validation in MCP servers**

Audience validation confirms that an access token was issued for this particular Model Context Protocol (MCP) server. It is always needed, because a correctly signed token from your authorization server might be meant for another service. Compare the audience exactly with the server's URL, or with the identifier that the authorization server uses for this server only. Don't accept a value that several servers share, such as `api`.